An engineering director asks her team a pointed question: after a company wires a model into its research, coding and automation features, what do its own leaders say got better? You.com provides one answer. In Anthropic's customer story, You.com CTO Bryan McCann described the effect of integrating Claude across the platform's features: "The reasoning, agentic capabilities, tool use, and overall answer quality for many users has increased so much." He named four areas: reasoning, agentic capabilities, tool use and overall answer quality. The features in question include the Research Agent and the coding assistance feature. The director should read this as McCann's qualitative judgment, and note that he framed the improvement as applying to "many users."